An insurance company's internal tools team is building a dashboard that shows the cloud sessions belonging to each claims project. A developer pastes project identifiers from a spreadsheet into the request, and one call fails with HTTP 400.

The call goes to the Claude Compliance API remote session list, `GET /v1/compliance/apps/sessions/remote`. Remote sessions are those that run in the cloud. Whenever this endpoint receives a `project_ids[]` filter that it cannot apply, it answers with status 400 and the type `invalid_request_error`. A malformed value produces this message:

```text
project_ids[] holds a value that is not a valid project id.
```

Resending the same request will not help. The developer should correct the bad value in `project_ids[]` and send the request again. Error handling should match on the status code and `error.type` first, because messages might be reworded over time.